Once a diagram is stored in the Claude Files API, a Python app can have it described without uploading it again. The user message needs two entries in its `content` list: the instruction as a text block, and a pointer to the stored picture. That pointer is a block of type `"image"` whose source is `{"type": "file", "file_id": ...}`. A message that references an expired file fails, and the Files API is not offered on Amazon Bedrock or Google Vertex AI.

```python
import anthropic

client = anthropic.Anthropic()  # SDK 0.124.0 or later

diagram = client.files.upload(
    file=("diagram.png", open("diagram.png", "rb"), "image/png"),
)

response = client.messages.create(
    model="claude-opus-5-6",
    max_tokens=16000,
    messages=[{
        "role": "user",
        "content": [
            {"type": "text", "text": "Describe this diagram."},
            {"type": "image", "source": {"type": "file", "file_id": diagram.id}},
        ],
    }],
)
```